The sending rules for user profile IDs on Amazon Bedrock and Claude Models on Google Cloud (Google managed) cover the ID and the sender. A user profile ID attributes a Claude request to an end customer. First, each ID must belong to a user profile that you created. Second, each request carrying an ID must originate from an AWS account or Google Cloud project that you linked to the organization that creates your user profiles. Follow both yourself, since a successful response on these platforms doesn't confirm that an ID matches your profiles.